After each call to the Claude Messages API, a code review bot extracts the text of the reply and throws the rest of the response away. Its maintainer wants to be able to say which teammate and which review thread were involved if Anthropic staff ever view an exchange.

One more logged field makes that possible. Every Messages API response body has an `id` (`msg_...`). The bot should store it beside internal metadata such as the application, end user, or conversation, in a log format of its own:

```json
{ "id": "msg_0ExampleExampleExample", "app": "review-bot", "user": "dev-42", "conversation": "pr-918" }
```

With Access Transparency enabled, a human view of covered content writes an `anthropic_access` event to the Compliance API Activity Feed. Its `resource_details.id` holds the same message ID, so a join against the log pinpoints the request that was viewed.